**Interview prep: "What goes into the prompt when you turn on async tools?"**

Async tools on the Claude Messages API need no beta header of their own. A slow call is answered immediately with `status: "running"` and completed by a late result, and Claude calls a declared wait tool when it has nothing else to do or say. A strong answer separates what the developer writes from what the API writes.

**What you write.** If users must see a report that Claude makes on one call before it waits for another, you supply a tool that sends the user a message. It goes in `tools` on the first request, like the wait tool. Your system prompt tells Claude to use the tool for those reports and to answer in ordinary text when no call is running. You also write the answer to each wait call, for which Anthropic recommends specific text.

**What the API writes.** With the wait tool in `tools`, the API might add a short paragraph to the system prompt. The paragraph uses some context window without counting toward input tokens. The short text that the API adds to running and late results does count. You neither author nor parse either one.

*Follow-up: "Do those measures guarantee a visible report?"* No. The messaging tool and the recommended text make it more likely, and Claude can still write text and then call `wait`. On Claude Fable 5, the recommended text helps less than on the other models.

*Follow-up: "Can you track calls by the reference in the added text?"* No. That short reference is for Claude only. It isn't the call's `id`, you never send or parse it, and it doesn't show that a result is real. Your application keeps its own record of running calls.